**Q: I'm the only person on my team trying out Claude Code, and I'd love to swap notes with other people who use it. Is there some community chat for that?**

There is: the Claude Developers Discord, reachable at https://anthropic.com/discord. The README of Anthropic's anthropics/claude-code repository invites people to join it to connect with other developers using Claude Code. It names three things to do there: get help, share feedback, and discuss your projects with the community. For reporting an actual bug, the README gives separate channels, namely the `/bug` command inside Claude Code and GitHub issues in the anthropics/claude-code repository.